**Is Files API expiry enough to serve as my cleanup mechanism for Claude uploads? PHP, current SDK.**

Don't treat it as a promise of deletion. File expiry in the Claude Files API, set with the `expiresInSeconds` parameter of `$client->files->upload()` in the Anthropic PHP SDK (0.43.0 or later, no beta header), is not a guaranteed-deletion control. The parameter sets when the file expires, between 3,600 and 7,776,000 seconds after the upload, and a message that references the file after that point fails. Whether expiry meets your data-handling needs is a separate question. Read the File expiration topic in the Files API documentation on platform.claude.com before relying on it for that purpose.